`omitted_source_url_count` is a number on the `ccr_agent_created` activity in the Claude API's compliance feed (GET `/v1/compliance/activities`). It counts the Claude Code agent's default repositories that were left out of `default_source_urls`, the list of default repository URLs, because they could not be safely rendered as a credential-free URL. With an empty list, a count of zero means that the agent was created without default repositories. An empty list with a non-zero count means that repositories were granted but could not be displayed.